Health Data Avatar (HDA), a plugin in the Claude marketplace, helps users securely collect, structure, and search their medical data, according to its listing. The listing names the kinds of material it covers: lab results, handwritten letters, prescriptions, PDFs, scans, clinical notes, and health journals. Wearables and apps also appear in that list, but the listing marks them with the word "soon," so they are described as upcoming.